**What is "Golden Hour" in Anthropic's skills repo? I saw the filename and couldn't tell.**

Golden Hour is one of the themes in the theme-factory skill, which lives in Anthropic's anthropics/skills repository on GitHub. Skills in that repository are folders of instructions, scripts and resources that Claude loads dynamically for specialized tasks. The theme is defined in `skills/theme-factory/themes/golden-hour.md`, which describes it as "A rich and warm autumnal palette that creates an inviting and sophisticated atmosphere." The file gives four colors (Mustard Yellow, Terracotta, Warm Beige and Chocolate Brown), a typography pairing of FreeSans Bold for headers with FreeSans for body text, and a short list of the kinds of content that the theme suits.